Terms in a customer's request for quote, such as payment, freight, packaging or liability terms, can clash with the standard terms of the plant receiving it. A clash of that kind must be flagged, and it must not pass through intake as silently accepted. The instruction is given to Claude by the `customer-inquiry-intake` skill, which reads incoming RFQs for estimators as part of Anthropic's Claude for Manufacturing plugin.